**A development address copied into production settings**

A karaoke-app developer copied an address from a local config file into the endpoint field for Inference hooks, the Claude Enterprise feature that asks your AI security server to allow or deny prompts. The type shown in **Recent errors** says what is wrong with the address.

`DlpWebhookBlockedError` means the URL is unparseable, or isn't `https://` on port 443. Anthropic sent nothing, and the circuit breaker, which stops enforcement after sustained failures, ignores it.

`DlpWebhookDisallowedAddressError` means the host written in the URL is `localhost`, an IPv6 address, or a private or internal IP address. This one counts toward the breaker unless shadow mode is on.

Swapping the address for a hostname that resolves to the same place doesn't help; the failure is then listed as a transport error. Use an `https://` URL on port 443 on a publicly routable host.